The docx skill in the resume-generator demo (anthropics/claude-agent-sdk-demos) lists five required dependencies, to be installed if they are not available. Pandoc handles text extraction, docx creates new documents, LibreOffice converts to PDF, Poppler supplies `pdftoppm` for converting PDF to images, and defusedxml provides secure XML parsing.

```bash
sudo apt-get install pandoc
npm install -g docx
sudo apt-get install libreoffice
sudo apt-get install poppler-utils
pip install defusedxml
```